# Administration features in Anthropic TypeScript SDK 1.21.0 to 1.25.0

Between 2026-12-14 and 2026-12-22, the Anthropic TypeScript SDK gained a group of features for managing keys, Workspaces, reports and Claude Tag Bundles. Each arrived in a specific version, and one was withdrawn again.

## Admin API keys

Version 1.21.0 (2026-12-14) made it possible to list, read, update and delete Admin API keys. It also allowed the API key list to be filtered by type and by principal, and it added `key_type`. Deletion lasted one week: version 1.24.0 (2026-12-21) removed the endpoint that deletes Admin API keys.

## Workspace storage setting

A Workspace has a `safeguards_storage` setting. Version 1.23.0 (2026-12-18) added the value `none` to it, for zero data retention.

## Usage and cost reports

The reports grew in two steps. Chat and session tags were added in 1.21.0, along with Claude Meetings as an option in the product filter. Claude Science joined that product filter in 1.23.0.

## Claude Tag Bundles

Read-only repositories for Claude Tag Bundles came first, in 1.21.0. Version 1.25.0 (2026-12-22) followed with support for Bundle credentials and domains, and with support for creating and renaming Bundles.

A script that filters a cost report by Claude Science and also creates Bundles therefore depends on additions from both 1.23.0 and 1.25.0, which makes 1.25.0 the first release with SDK support for both.